Description optimization is the part of the skill-creator skill (anthropics/claude-plugins-official) that tunes the description in a skill's SKILL.md frontmatter for better triggering accuracy, meaning Claude invokes the skill when it should. It requires the `claude` CLI tool, specifically `claude -p`. Because of this dependency, skill-creator tells Claude to skip description optimization when it is working on Claude.ai.